**Does Carvana use Claude Tag on a schedule too, or only when an alert fires?**

It does both. Besides responding to Slack alerts, Carvana runs hourly Claude Tag checks that catch failing pipelines and stale feature flags and start the fixes, according to Anthropic's case study. Some teams schedule these checks because not every issue needs to interrupt an engineer in real time. Alex Devkar, Carvana's SVP of Engineering and Analytics, said the approach costs less than continuous monitoring while helping engineers stay focused on higher-priority work.